**Is there a test call for telemetry destinations in the Anthropic Rust SDK?**

*I just created a telemetry destination for our organization, and I'd love to try it out from code. Does the Rust client have anything for that, or do I just retrieve it again?*

A dedicated method exists. Call `client.organization().telemetry_destinations().test(TelemetryDestinationTestParams)`. It sends `POST /v1/organizations/telemetry_destinations/{destination_id}/test`, where `{destination_id}` identifies the destination being tested, and awaiting it returns `TelemetryDestinationTestResponse`.

Retrieving is a different operation: `retrieve(TelemetryDestinationRetrieveParams)` is a `GET` on the destination's path and returns a `TelemetryDestination`. The `test` method is a `POST` to the `/test` subpath and has its own response type.